**I elevated to the right admin role through PIM, but deploying Claude for Excel from Integrated apps still fails. Am I missing a permission?**

The trouble is likely how the role was activated. The Integrated apps page in the Microsoft 365 Admin Center does not recognize roles activated through Microsoft Entra Privileged Identity Management (PIM), so deploying the Claude for Excel add-in fails from such an account. Microsoft lists this as a known issue under tracking ID 11126536.

To work around it, deploy from an admin account where the required role is assigned as permanently active rather than PIM-eligible. Individual users can still install the add-in themselves from the "Claude for Microsoft 365" listing on Microsoft AppSource.